# Troubleshooting questions for Claude Managed Agents

**Why does a curl call to `/v1/memory_stores` return a 400?**
One cause is sending two beta values together. That endpoint and its sub-resources take `anthropic-beta: agent-memory-2026-07-22` instead of `managed-agents-2026-04-01`, so in curl the value is swapped, not appended. The SDKs and the `ant` CLI make the switch automatically. The session call that attaches a store still uses `managed-agents-2026-04-01`.

**Why is a memory store missing on a self-hosted sandbox?**
The `ant beta:worker` CLI worker does not mount stores. The Python, TypeScript and Go SDK worker does, downloading each to its `mount_path` and syncing changes back on an interval. Memory stores are the only resource type self-hosted sessions accept, and they are unavailable on self-hosted environments on Claude Platform on AWS.

**Why was an advisor entry rejected with a 400?**
An advisor, declared as `{type:"advisor", model}` in a coordinator's roster, must be at least as capable as the agent's own model. A roster may hold at most one advisor, which can be its only entry.

**Why can't a sub-agent reach the advisor?**
Only the primary thread consults it, mid-turn, for strategic guidance like planning, getting unstuck or a final review. Roster agents can't consult it and the coordinator can't message it. Each consultation runs as a short-lived `anthropic.advisor` thread billed at the advisor model's rates, and a failure there never fails the turn.

**Why is the coordinator using an old sub-agent version?**
The roster in `multiagent:{type:"coordinator", agents:[…]}` is snapshotted when the coordinator is created or updated. An entry `{type:"agent",id}` resolves to the latest version at create time, `{type:"agent",id,version}` is pinned, and `{type:"self"}` spawns copies. Update the coordinator to pick up newer versions.